**Q: My understanding is that the LSEG equity research command looks back several years at a company's financials, not just the latest annual report. Correct?**

That is correct. The `/research-equity` command in the LSEG Financial Analytics Plugin, found in Anthropic's financial-services GitHub repository, calls the tool `qa_company_fundamentals` for the last 3-5 fiscal years. From that multi-year history it extracts four things: revenue growth, margin trends, leverage and earnings trajectory. This is the third step of the workflow, coming after the user's input and the analyst consensus estimates have been gathered. The results appear in the finished research note as a historical financials summary.